Priya maintains a Model Context Protocol (MCP) server for a design agency's shared drive. The drive holds thousands of files, and she has been hardcoding one entry per file. She wants to describe the whole family of files once.

In MCP schema version 2026-07-28, the `ResourceTemplate` type fits: it is a template description for resources available on the server. Clients receive these objects in the `resourceTemplates` array of a `resources/templates/list` result. Only two fields are required, `name` and `uriTemplate`. The fields `title`, `description`, `mimeType`, `icons`, `annotations` and `_meta` are all optional, so Priya can start small:

```json
{
  "resultType": "complete",
  "resourceTemplates": [
    {
      "uriTemplate": "file:///{path}",
      "name": "Project Files"
    }
  ],
  "ttlMs": 3600000,
  "cacheScope": "public"
}
```

She can add a `title` or `description` later without changing the two required fields.